**Decision guide: which route leads to HIPAA-ready Claude?**

HIPAA-ready Claude is meant for organizations that choose to process protected health information (PHI) through Claude. The route to it depends on the plan, the organization type, and any existing Business Associate Agreement (BAA).

**Are you on Free, Pro, Max, Ultra, or a Team plan?** None of these can enable HIPAA. The offering requires an Enterprise plan, either self-serve or sales-assisted.

**Is the organization a Claude for Teachers school or district?** HIPAA configuration isn't available to it, and Organization settings > Data and privacy shows no HIPAA option. Student data in these organizations is handled under the K-12 Terms of Service and the K-12 Data Processing Agreement, with FERPA-configured protections.

**Do you already have a BAA for Claude API usage?** Check the date on which it was signed.

| Signing date | What the BAA covers |
|---|---|
| Before December 2, 2025 | API usage only. It doesn't extend to the HIPAA-ready Enterprise plan, and adding that plan takes a new BAA signed with your Anthropic account team. |
| After December 2, 2025 | It can cover both API usage and the Enterprise plan under one agreement. |

**Are you on Enterprise?** The Primary Owner can check HIPAA Compliance under Organization settings > Data and privacy. Eligible organizations start the consent flow there by clicking "Enable." Some Enterprise organizations can't enable HIPAA from settings. When "Enable" is grayed out, the Primary Owner hovers over it to learn the next step, and if the message says to contact Anthropic Support, HIPAA is requested from Support.